Attaching a customer-managed key to a workspace, enabling Enterprise Frontier Safeguards there, or switching off its Anthropic Human Review (Anthropic reviewers looking at what automated safety monitoring finds) has a side effect on Claude Platform and Claude Models on Google Cloud (Anthropic managed). For organizations with Enterprise Frontier Safeguards or the Enterprise Data Controls beta, that single workspace begins getting records when Anthropic personnel view its data. Any one of the three changes activates these records, which are called Access Transparency.